Inheriting a law department's monitoring script, a contractor finds a query that sends several `user_ids[]` values together with `updated_at.gte` to spot recent claude.ai activity by custodians, the named people under a legal hold. That pairing needs replacing.

In the Compliance API for Claude Enterprise, combining `user_ids[]` with any `updated_at.*` bound is deprecated, and September 22, 2026 is the date after which it is rejected with a 400 error.

The supported approach moves the filtering into the script. It runs the organization-wide walk of `GET /v1/compliance/apps/chats` with `order_by=updated_at` and no `user_ids[]`, then keeps the entries whose `user` object has an `id` on the custodian list. Adding `order_by=updated_at` to the user-filtered query is no shortcut, as that also returns 400. The user-filtered listing remains right for exports ordered by `created_at`.